An agent needs somewhere durable to think, a sandbox for code, and a loop that keeps going after the browser tab closes. A chat interface needs a message array to render and callbacks to fire. Claude Managed Agents meets the first set of needs with its session but leaves the surface to the developer, while assistant-ui offers a composer, thread, tool cards and an approval gate but leaves out the runtime. That complementary fit is the reason the README of Anthropic's assistant-ui quickstart (claude-quickstarts) gives for pairing the two.